Long-running research tasks and a personal-brand engine are two things for which the Head of AI at Cox Communications, Eric Pace, said he turned to Cowork, while Claude Code handles "pretty much everything" for him. A thought partner is what Cox president Mark Greatrex said he gets from Claude, which he uses all the time. "It broadens my field of view, makes me a lot more creative, and a heck of a lot more productive," Greatrex told Anthropic.